**The language setting for Claude's voice mode**

The language setting for voice mode, Claude's spoken conversation feature, is in a different place depending on the platform. On mobile, go to Settings > Voice and dictation and tap "Language" under Voice mode. On the web and desktop, go to Settings > Capabilities and find Voice > Spoken language. If Voice isn't listed under Capabilities, the path is Settings > General, then Voice > Language. Languages other than English are in beta.